Control of the encryption key for an Enterprise Frontier Safeguards (EFS) Amazon S3 bucket on Claude Platform sits with the AWS account that owns it: the key policy allows that account's root `kms:*`. The policy's only other grant lets S3 encrypt inventory reports with `kms:GenerateDataKey`, restricted to the same account and bucket. Terraform defines this key as `aws_kms_key.retention`:

```hcl
enable_key_rotation      = true
customer_master_key_spec = "SYMMETRIC_DEFAULT"
deletion_window_in_days  = 30
```

The bucket it encrypts has `force_destroy` and `object_lock_enabled` both set to `false`, and it carries the tag `anthropic-efs-template-version` with the value `2`.